A support engineer named Tomás spends his mornings copying database error messages into a chat window, asking for a fixed query, and pasting it back. The Claude Cookbook guide "Text to SQL with Claude" (September 23, 2024) automates that chore in Python with a self-improvement loop: the SQL that Claude generates is executed, and any error goes back to Claude for correction. According to the guide, this loop makes a Text to SQL system, which turns plain-language questions into SQL, far more reliable for real-world applications.

The execution step captures the error text, with `run_sql` being the guide's helper that runs a query:

```python
def execute_sql_with_feedback(sql):
    try:
        result = run_sql(sql)
        return True, result, "Query executed successfully."
    except Exception as e:
        return False, None, str(e)
```

After a failure, the next prompt contains the error and the failed SQL, and asks for a corrected query. The default is `max_attempts=3`, which Tomás can adjust to his use case.